An editor plugin that Rafael wrote has an "undo the agent's changes" button. It always shows "All files restored", yet he suspects that some paths are occasionally left as they were, and he has been comparing folders by hand to check.

His button calls `rewindFiles` in the Claude Agent SDK for TypeScript. A rewind has safety guards that can refuse to restore or delete certain paths. Version 0.3.216 added an optional `skippedLinks` count to `rewindFiles` responses, which gives the number of paths that the guards refused to restore or delete. Rafael can read that count after each rewind and, when it is above zero, tell the user how many paths were skipped. Because the field is optional, his code also has to handle responses in which `skippedLinks` is absent.